"Unknown tool" fills the name column of a board-game publisher's weekly recap. The developer built a lookup table from the connector list of the company's Claude Enterprise organization, keyed by each connector's `id`, and then looked up every decision from the event history in it.

The key is the wrong kind of identifier. In the Compliance API's Activity Feed, the `mcp_server_id` of an `admin_connector_request_resolved` activity identifies the directory connector that the request was for. It isn't a connector's `id`, the value that `GET /v1/organizations/connectors/{connector_id}` takes.

Requests and blocks refer to directory connectors through `directory_connector.id`, so entries from `GET /v1/organizations/connector_requests` are the better thing to compare against. The recap still needs a fallback label, because a decision made in claude.ai can carry an older identifier. The Connectors API is in beta for Claude Enterprise, requires `anthropic-beta: ce-connectors-2026-09-16`, and isn't available with HIPAA readiness enabled.